`files.list` in Claude Managed Agents (beta) can trail the session's event stream slightly. After the `session.status_idle` event, output files take roughly 1-3 seconds to be indexed and show up in the listing. A Python client that gets nothing back from `client.beta.files.list` at that moment should try again once or twice.

```python
import time

for attempt in range(3):
    files = client.beta.files.list(
        scope_id=session.id,
        betas=["managed-agents-2026-04-01"],
    )
    if files.data:
        break
    time.sleep(2)
```